**Our writing tool lets users paste a draft for feedback. With web search on, will Claude go online for that?**

Analysis of content already in the conversation is one of the cases where a supported model such as `claude-opus-5-6` answers directly, even with the web search tool available. The same goes for creative writing, brainstorming, greetings and stable knowledge: established facts, math, science fundamentals and coding concepts.

A search is triggered when the request depends on information that is current, changing or outside the training data. That covers news, announcements, prices, rates, scores, statistics, and organizations, people or products that might have changed. An explicit request also counts, so a user who writes "look up the latest figures for my second paragraph" should expect a search. Your system prompt can shift this tendency either way.